A respawned Claude Code background session reads two settings files that can carry LLM gateway configuration: `~/.claude/settings.json` and the `.claude/settings.local.json` of the session's own project. Placing `ANTHROPIC_BASE_URL` plus its API key or token in either file's `env` block means `claude respawn <id>` can be run from whatever folder your shell is in. This is the remedy for the "No LLM gateway" message in the case where you used agent view in a project whose settings set the gateway.